**Sending one business unit to its own gateway**

After an acquisition, a newly added business unit keeps its own LLM gateway, while everyone else uses the company's main one. Fatima administers Claude Desktop 3P for both through the Enterprise Admin Console.

A permission policy, which holds settings for a single group, can give that group its own connection. In the unit's policy, Fatima clicks **Edit** next to **Inference provider**. The fields start as a copy of the organization-wide connection, but without the values of request headers. She changes the fields that should differ and enters the header values again.

From then on the group uses only this policy's connection and model settings. If Fatima later edits the **Connection** page, those changes don't reach the group, so she updates the policy separately. Changes to **Disabled models** are the exception: that organization-wide list still applies to the group.